**Could someone paste a working limited-networking environment, start to finish?**

*Rust `anthropic` crate, Claude Managed Agents. I have a `client` and learn best from whole snippets.*

Three statements cover it: build the network settings, wrap them in a cloud config on the create params, then send the beta call and keep the ID.

```rust
let network = BetaLimitedNetworkParams::new(); // list the hosts the agent needs in .allowed_hosts([...])
let params = EnvironmentCreateParams::new("my-dev-env")
    .config(BetaCloudConfigParams::new().networking(network));
let environment_id = client.beta().environments().create(params).await?.id;
```

`"my-dev-env"` is the environment's name. Before passing `network` along, chain `.allowed_hosts([...])` onto it with the hosts your agent has to reach. All three types come from `anthropic::types::beta::environments`. If you create environments in code like this, do it during setup and store `environment_id`; syncing files with `ant apply` is the recommended route.